After a sudden jump in traffic, the Claude API may answer with 429 errors that come from a ramp limit, the cap on how fast an organization's token usage on a model can grow. Moving a heavy workload to a different model should be done in stages, because ramp limits are kept separately for every model. To decide when to try again after a 429, look for the `retry-after` header and, when it is present, pause for the number of seconds it gives.